`read_network` gives Claude a text log of a tab's network requests in the Claude API's browser use tool (`browser_toolset_20260801`). Every line covers one request: method, URL, status, MIME type, and timing. With it, Claude can find the failed request behind a spinner without taking repeated screenshots. The member is disabled by default and is turned on through `configs`:

```json
{
  "type": "browser_toolset_20260801",
  "configs": { "read_network": { "enabled": true } }
}
```

The entries are page-controlled and often hold secrets, such as tokens in request URLs. Redact credential-like values you don't want in Claude's context, and truncate very long entries before returning them.